The project lead at a museum wants a yes or no before lunch: can curators query the collections database through Claude yet? A curator has just signed in to the connector and asked Claude to run one of its tools, and the engineer's terminal shows a line with `status` `202` rather than the `200` she expected.

Both values count as success. For an MCP tunnel in Claude Enterprise, the `mcp-proxy` service, the tunnel stack's proxy, logs `request completed` lines whose `status` is the MCP server's response. On Docker Compose she reads them within 2 minutes of the call:

```bash
docker compose logs --since 2m mcp-proxy | grep "request completed"
```

When the line for the collections connector's hostname, found in `request_host`, shows `200` or `202` at the time of the curator's request, the tunnel works. She can tell the lead yes.